**What's a "thread" in Claude Managed Agents? I keep seeing `/threads` under sessions and guessed it meant chat threads with different users.**

It refers to subagents, not users. In Claude Managed Agents (beta), a session thread is a per-subagent event stream in a multiagent session. To enumerate the threads of a session, call the ListThreads operation:

```http
GET /v1/sessions/{session_id}/threads
anthropic-version: 2026-10-21
anthropic-beta: managed-agents-2026-04-01
x-api-key: <your key>
```

The result is paginated, so one response may not contain every thread. In the Python and TypeScript SDKs the method is `client.beta.sessions.threads.list`, and in Go it is `client.Beta.Sessions.Threads.List`. The SDK adds the `anthropic-beta` header automatically on session calls; raw HTTP requests have to include it themselves.